**Guided setup for a Claude Code self-hosted environment**

*Q: I'm new to all this. Is there some kind of wizard for getting a self-hosted environment running?*

Claude Code has a guided setup for self-hosted environments (public beta, Team and Enterprise plans), which needs an Owner sign-in:

```bash
claude self-hosted-runner setup
```

It starts an interactive Claude Code session that walks you through creating the environment in the admin UI. It also starts a local runner (the process that executes sessions), confirms that the runner registers, and writes a cheat sheet to `./runner-setup/CHEAT-SHEET.md`.

Check your version beforehand. On versions older than 2.1.224, the command doesn't launch the guided setup; it starts a Claude session with those words as the prompt.